Fatima has several terminal emulators installed on her Linux workstation. Whenever she clicks a runbook step that launches Claude Code, the window that appears belongs to an emulator she rarely uses, without her fonts or key bindings.

The runbook step is a Claude Code deep link, a `claude-cli://` URL whose handler launches Claude Code in a detected terminal emulator. On Linux the handler checks in a set sequence: the `$TERMINAL` environment variable, then `x-terminal-emulator`, then a list of common emulators.

Because `$TERMINAL` comes first, Fatima fixes the problem by setting that environment variable to the command name of her preferred emulator, meaning the name she would type to start it. Deep links then open there.

This advice is for Linux. On macOS the remedy is to start `claude` once in the preferred terminal, and on Windows the order is fixed.